**Decision guide: modernize alongside the old system, or in place?**

This guide follows the advice of Anthropic's forward deployed engineers in "How to prepare for AI-driven code modernization projects," published September 23, 2026.

**Which type of modernization is it?** A transform (a cross-stack rewrite that keeps behavior fixed, such as COBOL → Java) and a reimagine (anchored in a behavioral spec) both build the target alongside the existing system and cut over once it is complete. An uplift (a same-stack version bump) has a second option, which is to modernize the live codebase in place while development continues.

**When does in-place work make sense for an uplift?** It is the usual choice in two cases: the system cannot be down, or the codebase changes so quickly that keeping a separate modernized copy current is difficult.

**How should an in-place uplift be organized?** The engineers report having seen three practices work:

1. Split the codebase into logical partitions, from the leaves inward.
2. Freeze and modernize one partition at a time.
3. Gate CI/CD so that new commits cannot undo a partition already modernized.

**What affects the token cost?** Reconciliation work caused by other teams merging during the run is one of four main drivers. The other three are the share of the codebase read versus changed, how involved the certificate (the conditions for a correct change) is, and how much test writing and repair it demands. In a regulated environment, verification is usually a larger share than writing the change.

**What comes first?** Step 6, "Run the modernization," begins with an end-to-end pass on a small part of the codebase, including reviewing and landing changes through the promotion policy, the agreed review path to production. Teams fix failures while they are cheap, repeat until confident, and then scale.